An agent still running on `claude-opus-4-5-20251101`, `claude-opus-4-6`, `claude-opus-4-7` or `claude-opus-4-8` can let the server hold its conversation between turns, as can one on `claude-opus-5`, `claude-opus-5-5` or `claude-opus-5-6`. Four Sonnet models qualify: `claude-sonnet-4-6`, `claude-sonnet-5`, `claude-sonnet-5-5` and `claude-sonnet-5-6`. The Haiku choices are `claude-haiku-4-5-20251001` and `claude-haiku-5-5`. Together these make up the Opus, Sonnet and Haiku models that work with message threads, a beta feature of the Claude Messages API.